**Q: I'm new to Claude Code. Some startup notices are hidden, and when a request fails I'm never sure what to do next. Any help built in?**

Version 2.1.326 added three small aids. Pressing Ctrl+O shows the startup notices that were hidden. After a request fails, the empty prompt displays a hint that says what to do. And when you're looking at a subagent's view where pressing Esc would stop that subagent, the footer shows an `esc to stop` hint, so you know what the key will do before you press it.